**Setting up PHP code intelligence in Claude Code with php-lsp**

The php-lsp plugin connects Claude Code to Intelephense, a language server for PHP. Two things have to be true before Claude Code gets anything from it: the plugin must be enabled, and the `intelephense` command must be on your `PATH`, the list of directories that the system searches for programs. The steps below cover both.

1. Install Intelephense globally. With npm, run:

```bash
npm install -g intelephense
```

If you use yarn, run this command instead:

```bash
yarn global add intelephense
```

2. Make sure that `intelephense` is on your `PATH`. Installing the package is the first half of the job, and the command also has to be reachable by name.

3. Enable the php-lsp plugin in Claude Code.

4. Work with files that end in `.php`, which is the extension that the plugin supports.

Once the plugin is on and the command can be found, Claude Code has four capabilities in PHP files. It can go to a definition, find references, read hover information, and use diagnostics.

Further details about the language server itself are on the Intelephense website at https://intelephense.com/ and on its npm page at https://www.npmjs.com/package/intelephense.